**Why would anyone question an accrual just because it's a nice even figure? A colleague said Anthropic's finance plugin flags those, and something about currency too.**

Your colleague is describing two of the common errors in the plugin's journal-entry-prep skill. Round-number estimates are "Suspiciously round amounts that may not reflect actual calculations." The concern is that the figure might not come from a real computation; the wording is "may not," so a round amount is something to check and is not automatically wrong. The currency item is incorrect FX (foreign exchange) rates, meaning foreign currency entries that use the wrong exchange rate or the wrong date. Both the rate and its date need a look.